A status code of 3 in Zoom RTMS means an invalid signature, and its name is `STATUS_INVALID_SIGNATURE`. Nearby codes point to other invalid items: 1 to the message type, 2 to the RTMS stream ID, 4 to the payload, 5 to the event list, 6 to the event type and 7 to the media type. Success is reported as 0, `STATUS_OK`. The partner-built Zoom plugin for Claude documents these numbers under the enum `RTMS_STATUS_CODE`.